An analyst at a fitness-wearable brand has already gathered reviews and press clippings on a publicly traded rival. His manager now asks how much people talk about the rival, how it does in search, and how fast it is growing.

The `competitive-brief` skill in the Marketing plugin of Anthropic's `knowledge-work-plugins` repository lists third-party, or secondary, sources for each of these questions. Social listening gives mentions, sentiment and share of voice across social platforms. SEO tools give keyword rankings, organic traffic estimates and content gaps. Financial filings give revenue, growth rate and investment areas, and the skill limits this category to public companies, which fits this rival. Community forums add user sentiment: the skill names Reddit and Discourse as examples of forums, and Slack communities as an example of industry chat groups.